**New to this. I have a Kubernetes cluster ready for Claude Managed Agents sandboxes. Do I just run `helm install` first?**

Not yet. The install begins on the Claude Managed Agents side, where you create a self-hosted environment with the `ant` command line:

```sh
ant beta:environments create --config 'type: self_hosted'
```

You also need an environment key for that environment, and the Console issues it. Keep the key and the environment's id at hand, because both go into a Kubernetes Secret, together with the base URL, before the `cma-sandboxes` Helm chart is installed. One Helm release holds the sandboxes of one environment, in a namespace of its own. Guard the key: its holder can read every session in the environment and post tool results to it.